Migration from a legacy workspace key to a personal or service account key on Claude Platform has four steps, in this order:

1. Decide the key type: personal or service account.
2. Create the new key.
3. Deploy the new key wherever the integration reads the old one.
4. Retire the old workspace key.

For the first step, a tool that only you run takes a personal key, and a shared or unattended workload takes a service account key.